Priya runs the software side of a small veterinary clinic chain and wants Claude to be able to work with the clinics' appointment system. She knows she has to build some kind of connector, but she does not know where it should run, how its actions should be shaped, or how users should sign in.

MCP Server Dev (mcp-server-dev), a plugin listed in the Claude plugin marketplace, addresses these questions. It provides skills for designing and building MCP (Model Context Protocol) servers that work with Claude. Its guidance spans four areas: deployment models (remote HTTP, MCPB and local), tool design patterns, auth, and interactive MCP apps. MCPB is the bundle format it uses for local machine access. After installing the plugin, Priya can ask "help me build an MCP server" to begin its guided workflow.